**I'm new to this space. Are any well-known pharma companies named as using Anthropic's life sciences offering?**

Three are named. According to Anthropic, Claude for Life Sciences is trusted by organizations like Eli Lilly, AbbVie and Sanofi to accelerate scientific discovery. The claim appears in Anthropic's Enterprise AI Transformation Guide for Life Sciences, among the next steps offered at the end of its closing vision, where readers are invited to learn about Claude for Life Sciences. The word "like" marks the three companies as examples, so the list should not be read as complete. The stated purpose for all three is the same one, accelerating scientific discovery, and the description is Anthropic's own.